**`aws cloudfront create-invalidation` in riv2025-long-horizon-coding-agent-demo**

`aws cloudfront create-invalidation` is the manual fix in Anthropic's archived `riv2025-long-horizon-coding-agent-demo` for CloudFront returning old content. `DIST_ID` stands for the distribution's ID, and the paths argument is `"/*"`:

```bash
aws cloudfront create-invalidation --distribution-id DIST_ID --paths "/*"
```

Running `make reset` also solves the problem, since CloudFront cache invalidation is one of the actions it includes.